A pause caused by `environment_archived_error`, `vault_archived_error` or `vault_not_found_error` takes two steps to undo on a scheduled deployment (an agent run on a cron schedule) in Claude Managed Agents (beta header `managed-agents-2026-04-01`). Step one removes the cause, either by fixing the referenced environment or vault or by updating the deployment to use another one. Step two is to unpause the deployment, shown here in the Python SDK.

```python
# after fixing the resource, or updating the deployment to use another one
client.beta.deployments.unpause(deployment.id)
```